**Troubleshooting: spend is higher than expected on Claude Enterprise**

*People outside Engineering are using Claude Code although only Engineering's custom role grants it.* Check their organization role. Access granted through a group's custom role applies only to members set to Custom. Members still on the built-in User role retain whatever is enabled for the whole organization.

*One member's usage keeps climbing past what teammates can spend.* Two causes are worth checking. An individual limit always overrides a group limit, whichever is higher, so a generous personal limit defeats a tighter group one. Alternatively, the member may have no limit anywhere: with no individual limit and none on any of their groups, their spend isn't capped. An org-wide limit, where set, is still the hard ceiling.

*A user reports running only a few tasks.* Claude Cowork's agentic workflows, multi-step execution and Skills generate intermediate tokens that may be invisible to the user. Claude Code sessions include system prompts, file context, tool calls and multi-turn reasoning. Chat is lighter, growing with message length and history. Add this comparison to user onboarding.

*Browser use costs more than chat.* Claude in Chrome's side panel is a Cowork session, so multi-step browsing consumes like other Cowork agentic work. Its controls are under Organization settings > Cowork.

*Slack spend grows despite group and per-user limits.* Channel work by Claude Tag (Claude in Slack, beta) bills to the organization's usage balance, outside those limits. Set the Claude Tag spend limit, and per-channel limits if wanted, at claude.ai/admin-settings/usage/claude-tag. Direct messages with Claude Tag are different: they bill to the sender's own seat.